`state` has a limit in Sign in with Claude (beta): a match confirms that a callback answers your request, but it doesn't reveal who approved. Anyone can begin a sign-in, send the link to a different person, and end up signed in as that person after the approval. An app that waits for the sign-in's outcome therefore must not have a back end receive the callback and hand over the result, whether by polling or another route. The sign-in has to complete on the device where it began.